**`tagged_spend_limit_id` and `spend_limit_id`**

`tagged_spend_limit_id` is the tagged ID of an org-level spend limit, for example `"spl_01..."`, in the form that the Admin API returns. In Anthropic's Compliance API feed (`GET /v1/compliance/activities`) it is an optional field of `platform_spend_limit_created`, `platform_spend_limit_updated` and `platform_spend_limit_deleted`. A second identifier, `spend_limit_id`, is the UUID of the limit. It is also optional, and it is carried by the `platform_spend_limit_updated` and `platform_spend_limit_deleted` activities.